**`MessageStream#accumulated_text` (Anthropic Ruby SDK)**

`accumulated_text` is a blocking method of `MessageStream`, the object returned by `client.messages.stream` in the Anthropic Ruby SDK. It waits until the stream has been read to completion, and its return value is every `text` content block of the response concatenated together.

```ruby
stream = anthropic.messages.stream(
  max_tokens: 1024,
  messages: [{role: :user, content: "Say hello there!"}],
  model: :"claude-sonnet-5-6"
)
puts(stream.accumulated_text)
```